**Our customers chat freely with Claude in our product. Can our account team just give us Covered Models under Legacy ZDR without extra terms?**

That route is closed to you. Requesting access without terms, through your account team or Anthropic support, is reserved for companies with no promptable offering. A product where outside people prompt the model and get open-ended responses is a promptable offering.

Your route is to accept separate terms. After your Enterprise Frontier Safeguards (beta) application is approved, the Verification Portal offers them once an organization is set to **Customer use**, a setting you can't undo yourself. They let the product use supported Covered Models (models that require data retention) under Legacy zero data retention. With a promptable offering, give this access only to eligible customers.